**What does the second request look like in the Anthropic Python SDK after Claude Opus 5.6 calls my weather tool with thinking on?**

Build one `tool_result` block for each `tool_use` block in the first response, matching `tool_use_id` to the block's `id`. Then call the Messages API again with the same `model`, `thinking` and `tools`. Here `client` is `anthropic.Anthropic()`, `response` is the first reply and `weather_tool` is your tool definition:

```python
tool_results = [
    {
        "type": "tool_result",
        "tool_use_id": block.id,
        "content": "Current temperature: 72°F",
    }
    for block in response.content
    if block.type == "tool_use"
]

continuation = client.messages.create(
    model="claude-opus-5-6",
    max_tokens=16000,
    thinking={"type": "adaptive", "display": "summarized"},
    tools=[weather_tool],
    messages=[
        {"role": "user", "content": "What's the weather in Paris?"},
        {"role": "assistant", "content": response.content},
        {"role": "user", "content": tool_results},
    ],
)
```

The `messages` list holds three entries: the original question, the untouched assistant content, and the results. Passing `response.content` whole carries any `thinking` blocks back, as the Claude API requires during tool use.